**How the "Build an async tool loop" program is laid out**

"Build an async tool loop", a tutorial in the Claude docs, presents its program in five parts. The parts aren't separate files: they go into one file, in the order given. The program drives async tools on the Messages API, the feature that lets an application answer a slow tool call at once and send the result later. Versions exist for Python, TypeScript, C#, Go, Java, PHP, Ruby and Rust.